After his team added a StackHawk plugin to Claude, a backend developer wants to look into the security findings for the service he maintains. He is unsure which part of the plugin handles such a request and what wording is tied to it.

The StackHawk API plugin in the Claude marketplace includes a skill named "api". Its description says to use it "when a user or agent needs to query the StackHawk platform for security reporting, findings analysis, or app management." The developer's request is findings analysis, one of those three uses, and the skill applies whether he asks himself or an agent needs the data. The description also lists triggers, the phrases associated with using the skill. They include "stackhawk api" and "security posture", so he can put either phrase in his request, for example by asking about the security posture of his service.